# How to finish a Claude Code update after the footer reports a failure

A red line reading `Auto-update failed · Run claude doctor` can appear in the footer of a Claude Code session. It means Claude Code tried to update itself in the background and the update didn't install. Nothing is required of you, and you can keep working. These steps are for when you want the update finished or want to know the cause.

1. **Don't expect the cause from `claude doctor`.** The footer recommends it, but its `Last update attempt: failed (install_failed)` line gives a date and no reason.

2. **Update from your shell.**

   ```bash
   claude update
   ```

3. **Check for success.** The update worked if the output has a line ending with `to version <new version>`. The equivalent signal for `claude install` is `Claude Code successfully installed!`.

4. **Read the error if it fails.** The message that `claude update` prints is the one to troubleshoot. One possibility is a verification failure:

   ```text
   Release verification failed for Claude Code <version> (<reason>). The update was not installed.
   ```

   Here Claude Code couldn't confirm that the release was genuine, so it installed nothing. Whatever version you already had continues to work.

5. **Act on the reason in parentheses.** A value beginning with `sidecar_fetch_` means you should run the same command again from your shell. Any other value means you should try the same command again later.

6. **Escalate a repeat.** Whatever the value, report the problem and include the full message if the verification failure comes back.